The official client SDKs for the Claude API are Anthropic's libraries for integrating the API into an application. They look after authentication and the formatting of requests. Requests and responses are handled in a type-safe way, and streaming is supported. Retry logic and error handling come built in. The SDKs also provide request timeouts and manage connections.